**Reading 401 and 429 failures from the Usage & Cost Admin API (Python)**

The message "Rate limit exceeded - try again later" corresponds to HTTP 429 and arrives as a `requests.exceptions.RequestException`. The message "Invalid API key or insufficient permissions" corresponds to HTTP 401 and arrives as a `ValueError`. Each call also passes `timeout=30`, a 30-second timeout, to `requests.get`. This behavior belongs to the `_make_request` method of `AnthropicAdminAPI`, the Python wrapper class in the Claude Cookbook.

```python
response = requests.get(url, headers=self.headers, params=params, timeout=30)
response.raise_for_status()
```